With a load test of its quiz generator planned for the afternoon, an e-learning team wants to pause the flow of Claude traces to its monitoring vendor, then turn it back on with the same settings.

The control is on the page of the OpenTelemetry destination, the entry that tells the Claude API which OTLP endpoint gets its spans. An admin opens the OpenTelemetry settings page in the Claude Console, makes sure the **Workspace** filter shows **All**, and clicks the destination. From there:

* Edit settings and click **Save** to change it.
* Click **Disable** or **Enable** to stop or resume export.
* Choose **Delete** in the **More actions** menu to remove it.

Deliveries stop within about a minute of disabling or deleting, so the team disables it a little ahead of the test. Spans from the disabled period are dropped and aren't sent later.